**`processed_at` on `user.mcp_elicitation_response` (Managed Agents on Amazon Bedrock, beta)**

`processed_at` is the time the service applied an answer to an `agent.mcp_elicitation`, an MCP server's request for a person to act. It stays null until that happens, which makes it always null in the response to a send-events request. That response returns a `user.mcp_elicitation_response` event for every answer, including ones the service never applies. The session's event list contains only the applied answer.